# How to build a review queue with session tags in the Python Agent SDK

A session is a stored conversation with Claude Code, and the Python Agent SDK (`claude-agent-sdk`) lets you attach a label to one so that you can find it again. These steps mark a session for review, list marked sessions, and remove the mark.

**1. Apply the tag.** Call `tag_session()`, a synchronous function that needs no `await` and returns `None`:

```python
def tag_session(
    session_id: str,
    tag: str | None,
    directory: str | None = None,
) -> None
```

`session_id` and `tag` are both required. Leaving out `directory` makes the SDK look through every project directory for the session.

**2. Read the queue back.** Each entry returned by `list_sessions()` has a `tag` field, so you filter with an ordinary comparison:

```python
from claude_agent_sdk import list_sessions, tag_session

sessions = list_sessions(directory="/path/to/project", limit=1)
if sessions:
    tag_session(sessions[0].session_id, "needs-review")

for session in list_sessions(directory="/path/to/project"):
    if session.tag == "needs-review":
        print(session.summary)
```

`list_sessions()` sorts newest first, so `sessions[0]` is the most recently modified session.

**3. Change or clear the tag.** Calling `tag_session()` again on the same session is safe, because the latest tag replaces the earlier one. To take a session out of the queue, pass `None` as the tag.

**4. Handle bad input.** The SDK Unicode-sanitizes a tag before it stores it. If nothing remains after sanitization, the call raises `ValueError`, which means an empty string is not a way to clear a tag. A `session_id` that is not a valid UUID also raises `ValueError`. When the session cannot be found, the exception is `FileNotFoundError`.